**Q: Which key, scope and URLs do I need for cloud Cowork and Claude Tag sessions? I already have an Admin API key.**

The Admin API key won't work: a call made with an `sk-ant-admin01-...` key returns 403 Forbidden. Use a Compliance Access Key that has the `read:compliance_user_data` scope. The endpoints are open only to Claude Enterprise organizations.

The Compliance API calls these remote sessions and exposes them in two places:

```
GET /v1/compliance/apps/sessions/remote
GET /v1/compliance/apps/sessions/remote/{session_id}/messages
```

The first lists session metadata, and the second returns the transcript of one session. Plan your request volume around two limits, because each call to either endpoint counts against the shared Compliance API rate limit and also against a second request budget that applies specifically to these endpoints.